# How to Open a Document Store Under the Small Business Plugin's Tenant-Scope Rules

These steps follow `tenant-scope.md`, a shared file in Anthropic's Small Business plugin. They describe what the plugin's skills tell Claude to do with a document store, meaning Google Drive, M365, Notion or Dropbox. Such a store is an input for the business owner's own files only.

**1. Confirm ownership before the first read.** Either of two checks is enough:

- The connected account's email domain or display name matches the `## Business context` block, which holds the business name and website domain.
- The owner has named the folder or file in the current session.

**2. Stop and ask if ownership is unconfirmed.** When no business context exists yet, or the account does not match, Claude is told to ask a one-line question:

> The Drive connected here looks like <account>; is that yours, or should I use an upload?

Nothing is to be read until the answer comes.

**3. Give mailboxes the same treatment.** A mailbox counts as a document store for this purpose. A connected Gmail or Microsoft 365 account is the owner's only once its address matches the business context or the owner names it.

**4. Search by name.** The second rule is titled "Search by name, never browse." Each query to the store must carry one of three things: the business name, the program or project name, or the exact file name the owner gave. "Recent files" and unscoped folder listings are never a way to discover material.